Students on a language-learning site see "Lesson failed" whenever the agent's session reports a problem, because the developer treats any such report as final and stops listening. In Claude Managed Agents (beta), a `SessionError` event on the stream does not by itself mean the work is over. If the session does give up, a `SessionStatusIdle` or `SessionStatusTerminated` event follows, and those events decide when the loop ends.

So the Rust SDK client logs `event.error` and goes on to the next event, with no `break` or `return` in that arm:

```rust
// Event = BetaManagedAgentsStreamSessionEvents
while let Some(event) = stream.try_next().await? {
    match event {
        Event::SessionError(event) => eprintln!("Session error: {:?}", event.error),
        Event::SessionStatusIdle(idle) => {
            if idle.stop_reason.kind() != "requires_action" {
                break;
            }
        }
        Event::SessionStatusTerminated(_) => break,
        _ => {}
    }
}
```

Here `stream` is the session's event stream, opened with `events.stream(&session.id).await?`.